**Approval requests on financial, high-risk, and internal company sites**

Claude might stop and ask for approval, sometimes before each action, while it works on a financial, high-risk, or internal company site in the Browser pane, the tabbed browser in Claude Desktop's Code tab. This can happen regardless of the fact that your permission mode usually shows no site permission card. For these three kinds of sites, the requests can appear even in Auto mode and in Bypass permissions mode.